**Q: An older note on our wiki calls Claude's thinking a beta feature and has a blank next to "ZDR." What should those lines say?**

Replace "beta" with "stable," because that is the status of the thinking feature, which lets Claude reason through a problem before answering. For the second line, ZDR stands for zero data retention, and thinking is ZDR eligible. Write the caveat next to it rather than a bare "yes": restrictions apply to Covered Models. An accurate entry would read, "Thinking on Claude Platform: stable; ZDR eligible, with restrictions applying to Covered Models."